Because Claude Desktop and claude.ai load interactive widgets from subdomains that are generated, a network allowlist has to match a whole family of hostnames. These widgets display some tool results inside a conversation, and MCP Apps from certain connectors are one case. The rule an administrator should add for them is `*.claudemcpcontent.com`, written with its wildcard left in place.